**Why Claude Opus 5.6 and Sonnet 5.6 refuse older computer use tools**

A computer use request to Claude Sonnet 5.6 or Claude Opus 5.6 is rejected if it names `computer_20251124` or an older tool version, and Amazon Bedrock is no exception. Those earlier versions remain beta on each of the five platforms that offer computer use: Bedrock, Vertex AI, Microsoft Foundry, Claude Platform on AWS and the Claude API. The version to use with both models is `computer_toolset_20260801`, which is GA and is sent without a beta header.